# Case study: one turn, four calls, one failure

An agent built on the beta browser and computer toolsets, in Anthropic's Python or TypeScript SDK, passes a browser instance and a desktop instance in the same `tools` list. Imagine a single turn that holds these calls:

| Order | `toolset_name` | Tool | Outcome under the tool runner |
| --- | --- | --- | --- |
| 1 | `browser` | `navigate` | Runs |
| 2 | `computer` | `left_click` | Fails |
| 3 | `computer` | `type` | Skipped |
| 4 | `browser` | `navigate` | Not skipped |

**Delivery.** The tool runner, the SDK helper that runs the agentic loop, reads `toolset_name` on every call. The value is `browser` or `computer`, and the call goes to the instance that matches.

**The skip.** Call 3 is dropped because it follows a failure in its own toolset during the same turn. Call 4 survives, since a failed computer call has no effect on the turn's browser calls. The rule is symmetric: had call 1 failed, call 4 would be the one skipped.

**Timing.** Calls 1 and 4 never overlap. One toolset executes its calls one at a time, and no option changes that.

**The same turn without the runner.** A hand-written loop has to reproduce the table itself:

1. Find the instance whose `toolset_name` (`toolsetName` in TypeScript) equals the call's `toolset_name`.
2. Answer through that instance's `tool_result` (`toolResult` in TypeScript).
3. Record failures separately for each toolset in each turn. A single shared flag would wrongly skip call 4.
4. Answer call 3 with the computer toolset's skipped-call text. The browser toolset has its own text for its skipped calls.